**`session.status_idle` and `session.status_terminated` as turn endings**

`session.status_idle` ends a turn in a Claude Managed Agents session with async tools (the agent works while calls run) unless its `stop_reason.type` is `"requires_action"`. `session.status_terminated` also ends it. If the idle event has `stop_details`, the turn stopped early, for example on a refusal, and `stop_details.type` gives the type. This Python handler excerpt returns `True` when the turn is over:

```python
if event.type == "session.status_idle":
    if event.stop_details:
        print(f"Stopped early: {event.stop_details.type}")
    return event.stop_reason.type != "requires_action"
return event.type == "session.status_terminated"
```